Recruiters at a staffing agency tend to admit candidates the instant a name appears, sometimes before the candidate's browser has finished connecting. The contractor who built their interview tool on the Zoom Video SDK already stores each admission on his server. He now needs to decide when the candidate's page should check it.

The Video SDK web troubleshooting guide in the partner-built Zoom plugin suggests considering a one-time transfer lookup when the customer joins the waiting session. It calls this a race guard, meaning a check that covers the case where the transfer message and the join happen in the wrong order. The command channel that carries the message does not replay history, so a message sent too early is missed. With the lookup, the candidate's page asks the backend once, on waiting join, whether transfer details already exist. The guide offers this as something to consider, alongside keeping backend transfer state.